**Comparison: what eligible customers get before and after Enterprise Frontier Safeguards is ready**

Anthropic's September 1, 2026 entry in the Claude changelog on Enterprise Frontier Safeguards (EFS) set out two arrangements for eligible customers. One is an interim measure, and the other is EFS itself. The table places them side by side as Anthropic described them on that date.

| | Interim arrangement | EFS |
|---|---|---|
| When it applies | Until EFS is ready | Once EFS is ready |
| What Anthropic said it provides | Zero data retention on Claude Fable 5 and Claude Fable 5.1 | The privacy of zero data retention, combined with safeguards for detecting misuse |

Zero data retention appears in both columns, in different roles. During the wait, it is what eligible customers receive, on the two named Claude Fable models. In EFS, its privacy is one part of a pair, and misuse detection safeguards are the other part.

Anthropic made a further statement about EFS that concerns where data is held. The company said that EFS will store data in cloud infrastructure that the customer controls. Like the pairing of privacy and safeguards, this was stated as a future property of EFS.

The way to begin, according to Anthropic, is to request access through the form in the announcement. The changelog listed the entry under the Security department, with Enterprise and API as its account types.